**What `MessageAccumulator` does**

Part of the `com.anthropic.helpers` package in the Anthropic Java SDK, `MessageAccumulator` turns the events of a streamed Claude API response into the final message. That message covers four things: the content, the tool calls, the stop reason and the usage. Because the helper does this work, application code should not concatenate deltas (the incremental fragments carried by stream events) to rebuild the reply. Streams opened with `client.beta().messages()` use `BetaMessageAccumulator` instead.

```java
MessageAccumulator accumulator = MessageAccumulator.create();
try (StreamResponse<RawMessageStreamEvent> streamResponse = client.messages().createStreaming(params)) {
    streamResponse.stream().forEach(accumulator::accumulate);
}
Message message = accumulator.message(); // throws unless the stream was read to its end
```